**Q: I thought every Claude Tag admin could appoint channel managers, but one of ours can't add any. Is something broken?**

The **Claude Tag Admin** permission isn't enough by itself. Channel managers, the Enterprise plan members who set up Claude in specific Slack channels without being Owners, can be added or removed by an Owner. A Claude Tag admin can add or remove them only when the admin's custom role also sets **Identity & Access** to **Can manage**.

Check your colleague's role for that setting. If it's missing, an Owner can add the channel managers directly, or the role needs **Identity & Access** set to **Can manage** alongside **Claude Tag Admin**.